**Infor M3 onboarding in Claude for Manufacturing**

With Infor M3 as the ERP, Claude for Manufacturing onboarding checks each call in the table of `shared/erp-connectors.md` once, using a narrow filter, and marks it **answers**, **empty** or **fails**. "Record does not exist" counts as empty. A failing call is reported with its error and marked **not checked**. Company and division come from `MNS150MI_GetUserData_CurrentUser`. The user is asked which facilities, warehouses and items are this plant's, with the user's defaults proposed but never assumed. Work orders are **ERP** when `PMS100MI_SearchMO` returns the facility's manufacturing orders, and otherwise MES only.